Pet owners chatting with a veterinary clinic's appointment bot, built on the Claude API, complain about the pause before each reply. The developer has a dozen ideas for shortening it and wonders whether to test them all against each other.

The method for that is the measured search, a staged way of optimizing a Claude API workload's latency by weighing many changes on an eval (a set of tasks whose results are scored). It assumes three things. The project has an eval that covers this workload, the developer wants many changes compared against each other, and a budget for measuring is approved or about to be.

The clinic's developer has the ideas and the money, but no eval of appointment conversations. With one of the three missing, the measured search does not apply yet, and the approach to use is trying one change at a time.